**`BetaCitationConfig` and `BetaCitationsConfigParam`**

`BetaCitationConfig` is an object in the Claude beta Messages API with one field, a boolean named `enabled`, whose default is false. A similarly named object, `BetaCitationsConfigParam`, also has a boolean `enabled` field, but there it is marked optional. The first name uses the singular "Citation", while the second uses the plural "Citations".

```
BetaCitationConfig
  enabled: boolean   (default: false)

BetaCitationsConfigParam
  enabled: optional boolean
```